**MCP subregistry**

A subregistry is a kind of aggregator, that is, a downstream consumer of the MCP Registry that provides additional value. What sets it apart is that it also implements the OpenAPI spec defined by the MCP Registry. As a result, clients such as MCP host applications can consume server metadata from it through a standardized interface. The MCP Registry is currently in preview, and breaking changes may occur before general availability.